A developer at a payroll software firm automates deployments with a shell script that reads a chart digest from a variable and inserts it into a Helm command. One day the lookup returns nothing, and she asks what would happen if the script carried on.

For the Claude Enterprise MCP tunnel chart, the digest pins the install to the exact chart that was verified. The reference has this form:

```text
oci://us-docker.pkg.dev/anthropic-public-registry/charts/tunnel:<chart-version>@<chart-digest>
```

When the digest is empty, Helm installs whichever chart the registry serves, which may not be the one she checked. Any script that supplies the digest therefore has to stop on an empty value. Her fix is to test the variable first and exit before `helm install` runs if it holds nothing.